For `mcp_toolset`, which covers the tools from MCP servers in Claude Managed Agents, the permission policy starts out as `always_ask`, the policy for tools that a person reviews first. The recommended setup does not change it. This holds even when the prebuilt toolset, `agent_toolset_20260401`, is set to `permission_policy: {type: auto}`, where the server runs safe calls, denies high-risk ones and pauses those it cannot judge. The two toolsets end up with different policies in the same agent.